Asking Claude for several steps at once does not cancel the pauses between them; only a plain-words instruction from the person does that. Each answer settles a single stop, so a yes to the spend is not a yes to the verdicts. At a stop Claude begins nothing further in the same turn, reading included, reports surprises in the Found part instead of saving them for a closing summary, and, with no one available to reply, leaves the check-in as the last thing written. These are the check-in rules of Anthropic's single-agent-loop skill (anthropics/single-agent-loop-kit).